**Our job accidentally sent the same project delete twice to the Claude Compliance API. The second call returned a 403. Does that mean the first one failed and the project is still there?**

Not necessarily. For a project in the new projects experience, two refusals can be returned after an earlier call already deleted it: the 403 with error code `organization_compliance_restricted`, and the 403 with no error code whose message begins `Your API key can delete this kind of`. Neither proves that the project still exists, so verify its state separately. A 404 won't settle the question alone, because the API doesn't return every project in the new projects experience.